**How to turn on tool search with the Claude API Python SDK**

The tool search tool lets Claude load tool definitions only when it needs them. Enabling it takes three changes to a Messages request.

1. Add a search tool entry to `tools`. It carries just `type` and `name`.
2. Keep the complete definition of every tool in the `tools` array, including the ones that should stay out of the initial context.
3. Add `defer_loading: true` (written `True` in Python) to each tool that should wait until it is discovered.

```python
client = anthropic.Anthropic()

response = client.messages.create(
    model="claude-opus-5-6",
    max_tokens=2048,
    messages=[{"role": "user", "content": "What is the weather in San Francisco?"}],
    tools=[
        {"type": "tool_search_tool_regex_20251119", "name": "tool_search_tool_regex"},
        {
            "name": "get_weather",
            "description": "Get the weather at a specific location",
            "input_schema": {
                "type": "object",
                "properties": {"location": {"type": "string"}},
                "required": ["location"],
            },
            "defer_loading": True,
        },
    ],
)
```

One tool or more has to remain non-deferred, and normally that role falls to the search tool, as it does here. At the start of this request, `claude-opus-5-6` sees only `tool_search_tool_regex`; any other tool without the flag would be visible too.

The model searches, finds `get_weather` and calls it, and the response finishes with `stop_reason: "tool_use"`. Your application takes over at that point. Run `get_weather` yourself and send the output back as a `tool_result`, the same way you handle any ordinary tool call.